Connecting the bucket, enabling the feature for each workspace and attaching any key all happen in the Claude Console. They build on a Google Cloud Storage bucket, a key and Anthropic's access, which a cloud admin creates by running a Console-supplied setup file, and afterward your reviewers review Safety Cases. For Enterprise Frontier Safeguards (beta) on Claude Models on Google Cloud (Anthropic managed), those Console steps belong to an Organization Admin.